Once a first conversation summary exists, it needs refreshing as the chat with Claude grows. The Claude Cookbook's instant compaction demo, written in Python with the Anthropic SDK, waits for 2000 new tokens by default and then triggers an update of that summary, known as the session memory. Before the initial memory has been created, this interval has no effect. The value is controlled by the `min_tokens_between_updates` parameter of the `InstantCompactingChatSession` constructor:

```python
min_tokens_between_updates: int = 2000,
```